The funding-digest skill in the partner-built S&P Global plugin (anthropics/financial-services) makes an AI disclaimer mandatory on the PowerPoint slide it generates. The disclaimer goes in the footer, at the bottom of the slide, as a prominent yellow banner. Its wording is fixed: "Analysis is AI-generated — please confirm all outputs". The skill states that this text is not optional and that the report is incomplete without it.